**Q: I worry the executor will either obey the advisor blindly or wave it off after one green test run. How does Anthropic's suggested prompt handle both?**

The suggested advice-handling block for Claude's advisor tool (beta), aimed at coding tasks, tells the executor model to give the advice serious weight and names two grounds for adapting. One is empirical: the executor followed a step and it failed. The other is primary-source evidence that contradicts a specific claim, as in "the file says X, the paper states Y".

A green run is not on that list. In the block's words, "A passing self-test is not evidence the advice is wrong — it's evidence your test doesn't check what the advice is checking."